`zoom-mcp` is a skill in the partner-built Zoom plugin for Claude, kept in the GitHub repository anthropics/knowledge-work-plugins. It gives guidance for the plugin's bundled Zoom MCP (Model Context Protocol) connectors when someone is planning or troubleshooting tool-based access to meetings, recordings, meeting assets or transcripts. Its frontmatter marks it as not invocable by the user:

```yaml
name: zoom-mcp
user-invocable: false
```

The skill asks that `design-mcp-workflow` or `setup-zoom-mcp` come first. After that, work is routed to `zoom-mcp` for tool-surface details, auth expectations and MCP-specific constraints.